A booking tool for dog groomers serves many small salons, and all of their Claude requests look alike. The developer stuffs a salon name into his own logs and wonders whether the platform can tie requests to each customer itself.

User Profiles is the Claude Platform feature to evaluate. Its documentation starts at `https://platform.claude.com/docs/en/manage-claude/user-profiles.md` and links to one page per task:

- `how-user-profiles-work`: who needs profiles
- `attribute-requests`: each SDK's code to create profiles and attribute requests
- `manage-profiles`: update and delete code
- `platforms`: the rules for each cloud platform
- `check-eligibility`: which customers are eligible for zero data retention

He begins with `how-user-profiles-work` to learn whether his product needs profiles at all. If it does, he takes his language's code from `attribute-requests`, turns to `manage-profiles` when a salon changes or leaves, and reads `platforms` before running on a cloud platform.